Lawyers at Anthropic receive conflict-of-interest recommendations in Slack and are the ones asked to approve them. Each recommendation comes from Claude, which has analyzed an employee's submission against the conflict-of-interest policy framework. The submission names the employee's department and manager and describes the activity being proposed, and it is made through the Outside Business Activity Request Form.